**`.claude/launch.json` for Next.js with Yarn**

`.claude/launch.json` configures the servers that the Claude Desktop Code tab previews. The version below runs a Next.js app using Yarn on port 3000. Its single entry is named `web`, sets `runtimeExecutable` to `yarn` as the command to run, and passes `dev` as the only item in `runtimeArgs`.

```json
{
  "version": "0.0.1",
  "configurations": [
    {
      "name": "web",
      "runtimeExecutable": "yarn",
      "runtimeArgs": ["dev"],
      "port": 3000
    }
  ]
}
```